**Q: So the `.json` file in an Anthropic SDK accumulator fixture has to equal the accumulated message exactly, field for field?**

No, the check is looser than full equality. In the shared accumulator fixtures in anthropics/anthropic-sdk-php, `<case>.json` holds the expected accumulated message in non-streaming shape, meaning the form that the non-streaming endpoint returns. Tests build the actual message by accumulating the events in the matching `<case>.txt` capture, then assert that the expected message is a deep subset of that actual message. What the expected file specifies has to match under the fixtures' rules for objects, arrays, scalars and `null`. For objects, the requirement runs from expected to actual: every expected key must be present in the actual value and match recursively.